The `environment` option of the CDK stack in anthropics/riv2025-long-horizon-coding-agent-demo, an archived demo repository, allows separate stacks for dev, staging and prod. Each environment gets a separate ECS cluster, a separate EFS filesystem, separate log groups and isolated resources. The infrastructure README shows one command per environment, with staging and production also setting CPU and memory.

```bash
cdk deploy -c environment=dev
cdk deploy -c environment=staging -c cpu=2048 -c memory=8192
cdk deploy -c environment=prod -c cpu=4096 -c memory=16384
```